Inference hooks hold each governed Claude prompt for an allow or deny verdict from an organization's AI security server, and Anthropic states two properties of that exchange. The requests are signed, and the handling of failures is configurable. Both properties appear in the August 5, 2026 announcement of the beta for Enterprise organizations, which covers claude.ai, Cowork, and Claude Code.